Priya maintains an internal catalog of Claude Code plugins for her engineering department. A colleague's plugin kept showing the catalog's label instead of the one its author had written, so she flipped `strict` in the catalog entry, expecting that to change which side won. Nothing changed.

In Claude Code, a plugin can be described twice: by its own manifest, `.claude-plugin/plugin.json`, and by a marketplace entry that lists it. The entry's `strict` field, which defaults to `true`, decides whether the entry may add components to a plugin that has a manifest. It doesn't decide metadata conflicts. These have a fixed precedence regardless of `strict`:

- `defaultEnabled` and display fields such as `displayName`: the entry wins.
- `version`: the manifest wins.
- `name`, when the two differ: `enabledPlugins` uses the entry name, and components are namespaced under the manifest name.

Priya should edit `displayName` in the marketplace entry and leave `strict` alone.